**Q: I've always generated Excel formulas by counting back from the current row. That's fine under datapack-builder as long as the offsets are right, isn't it?**

No. The datapack-builder skill in Anthropic's financial-services repository (investment-banking plugin) lists hardcoded relative row offsets and magic numbers as a common mistake, and it marks these two lines as wrong:

```python
formula = f"=B{row-15}/B{row-19}"
formula = f"=B{current_row-10}*C{current_row-20}"
```

It gives three reasons. Offsets break silently when rows are added or removed. Their correctness can't be verified by reading the code, since nothing says what `row-15` or `row-19` points to. They also make the delivered Excel file very hard to debug. The skill's alternative is to store each row number in a named variable when the row is written and to reference that variable in the formula.